Maintaining any one of the official Model Context Protocol (MCP) SDKs carries a default status with it: that person is a WG Member of the MCP SDK Working Group. To see who holds the status, look at the maintainers recorded in MAINTAINERS.md and at the matching roles in the GitHub repository modelcontextprotocol/access. Where a WG Member has to be approved, the authority for that decision lies with WG Member sponsors.